**The token never arrives at a plain-HTTP catalog**

Tomás, a lab systems administrator, serves a plugin catalog from a test box at an `http://` address. He wrote a script to generate a fresh access token for each request, yet the server logs show no token, and the script leaves no sign of having run.

In Claude Code, such a script is a `headersHelper` command (v2.1.238 or later), whose JSON output becomes HTTP request headers. Tomás set it on the marketplace's `url` source, the settings entry that registers a hosted `marketplace.json`. When the marketplace URL doesn't start with `https://`, Claude Code doesn't run that source's command. Requests then carry only the headers listed in the source's `headers` field.

To get the generated token sent, he should serve the catalog over HTTPS and register it under an address such as `https://plugins.example.com/marketplace.json`.